**Q: Claude Cowork all runs on Anthropic's servers like claude.ai, right? So our Enterprise endpoints don't matter?**

That depends on how people use it. When members on Enterprise plans use Cowork as a separate option, it runs locally by default on each user's machine, with code execution sandboxed in a kernel-isolated environment. Its infrastructure requirements therefore differ from those of claude.ai, and your endpoints do matter.

Two cases run in Anthropic's cloud instead. Claude Cowork sessions on the web and mobile run there. In the unified Claude experience, which brings Chat and Cowork together, work that needs to run code or use files also runs in Anthropic's cloud.